**Auto mode's classifier fallback notice in Claude Code 2.1.327**

Auto mode in Claude Code shows a notice when it falls back to billed classifier requests. Version 2.1.327, released November 17, 2026, reworded that notice to say that an upcoming release removes the fallback. According to the notice, once the fallback is gone, each action it would have checked will either be asked about or denied.